**Where does Claude actually fit into Joseph Powell's drug discovery work at Garvan?**

By Powell's account, Claude speeds up the steps that follow a genetic finding. Professor Joseph Powell of the Garvan Institute of Medical Research said his team was using Claude to accelerate how it takes its findings about the cellular mechanisms of genetic disease factors, identifies and informs experiments, and designs new treatments for the targets it has discovered. He summed up the effect as "a dramatic speed-up in the time it takes to go from a genetic signal to a potential therapy." That assessment is his own, given in a customer Q&A published by Anthropic.